Most Slack channels at a weather-app company accept the nightly job that returns Claude's settings to inherited values. One channel, used by the forecasting engineers, answers with `400` each night. An organization owner had picked a special environment for it in claude.ai.

That environment is a restricted runner pool: a Claude Tag environment that only some members may use, chosen by an organization owner in claude.ai. The Claude Tag API, in beta for Claude Enterprise organizations, usually treats `null` as "inherit this setting again". A request that clears a stored environment of this kind is refused with `400`. A stored reply mode, which sets how Claude takes part in a channel, can't be cleared either.

The job should omit the environment for that channel, because an omitted setting keeps its value. Otherwise the whole update is lost: one rejected setting prevents all of them from being stored.